A gateway that receives a request from Claude Tag needs to know which single agent, in which organization, is calling. Both answers are packed into one URI of the form `wimse://identity.anthropic.com/org/<YOUR_ORG_ID>/agent/<AGENT_ID>`, where the `org_` segment is the organization ID and the final segment is the agent's `cagt_` ID. That URI is the token subject of the Claude Tag identity token, and the sample gateway in anthropics/claude-tag-wif-gateway-sample uses it to map a caller to a principal.